New objects from Enterprise Frontier Safeguards (EFS) on Claude Platform can take a while to appear in a customer's own bucket. The delay is possible on both Amazon S3 and Google Cloud Storage. A company that links a workspace to such a customer should mention it up front, as one of the things the customer can expect. It matters during verification, when the customer checks the bucket after test requests.